A museum's archive scripts already do all their AWS work in Python with Boto3, and the archivist wants exhibit captions from Claude without adding another library. Boto3 can call Claude on Amazon Bedrock directly through the `bedrock-runtime` service:

```python
import boto3
import json

bedrock = boto3.client(service_name="bedrock-runtime")
body = json.dumps(
    {
        "max_tokens": 256,
        "messages": [{"role": "user", "content": "Write a caption for a brass sextant."}],
        "anthropic_version": "bedrock-2023-05-31",
    }
)

response = bedrock.invoke_model(
    body=body, modelId="global.anthropic.claude-opus-5-6"
)

response_body = json.loads(response.get("body").read())
print(response_body.get("content"))
```

The model ID is passed as the `modelId` argument, while the JSON body carries `max_tokens`, `messages` and `anthropic_version`. With Boto3 the caller sets that version, so the Anthropic SDK's default version doesn't apply. After parsing, Claude's output is in the `content` field. Claude Opus 5.6 is a Covered Model, so the account must meet its data retention requirement before the first call.